**Near-miss review: a group mapping copied to a shared issuer**

*Scenario.* A platform team runs a self-hosted Claude Managed Agents server and wants GitHub Actions jobs to call it with OpenID Connect (OIDC) tokens. An engineer drafts a new issuer entry under `auth.issuers` in the settings file by copying the `roles` list from the company's Okta entry:

```yaml
roles:
  - group: cma-admins
    role: admin
  - group: "eng-*"
    role: developer
```

A colleague stops the change before the servers are restarted.

*Why it was dangerous.* GitHub Actions, like Google, signs tokens for every customer under a single issuer URL. Someone outside the company can get a token for the server's audience. For such a provider, nothing except the `roles` entries keeps outsiders out, and the copied entries aren't safe in that job.

*Corrected fields.* The number below is a placeholder for the team's own value:

```yaml
groups_claim: repository_owner_id
roles:
  - group: "1234567"
    role: user
```

*Rules applied.*

1. `groups_claim` names a claim whose values only the team's callers hold. For Google the choice would be `sub`, since its tokens contain no groups. The team rejected `email` for any shared provider, because a company address can be attached to a personal account.
2. Every permitted value appears as a quoted `group`, free of `*` and `?`.
3. All other `roles` entries are deleted.
4. `default_role` is not set.

*Open follow-up.* The team is considering replacing the built-in roles with its own authorization service. After that change the server would stop reading `roles`, so the list above would protect nothing, and the authorization service would have to refuse outsiders itself.